What do smart reports, Code Review (research preview), Claude Security scans (beta) and Claude Approvals (beta) have in common? Anthropic runs them for the organization, and each makes model calls of its own. The outcome of those calls is visible to the organization while the transcripts are not. None of the calls counts as a governed request, so a Claude Enterprise organization's AI security server gives no verdict on them. They are examples of features whose own calls lie outside Inference hooks.